**`/code-review --stack` in Claude Code**

`/code-review --stack` arrived in Claude Code 2.1.352 (December 17, 2026). The `--stack` flag extended the `/code-review` command so that a single run reviewed a branch together with the branches it is stacked on, and the findings came back grouped by branch. Combined with `--comment`, the flag sent each finding to the pull request of the branch that the finding belonged to.

```
/code-review --stack
/code-review --stack --comment
```